**What process should I follow to pick between Claude's 5-minute and 1-hour prompt cache, and can I decide lazily once I see the user slowing down?**

Measure the gaps between consecutive requests within your conversations, then match that pattern to Anthropic's duration guidance. Some rules apply to any model, and others name specific models such as Claude Opus 5.5 or Claude Fable 5.2. A rule naming your model wins over an any-model rule.

Decide when the conversation starts. Switching later has a one-time cost: when Anthropic added a 1-hour turn to a conversation cached at 5 minutes, that first turn wrote the entire prompt again. At 100,000 tokens on Claude Opus 5.5 this came to $0.80 USD, while a turn that read the cache cost $0.02 USD of input.